During an outage drill, a developer at a web-hosting company gives the on-call assistant one additional ability, looking up server status, for a single conversation. The lookup works, but the assistant no longer has the tools it normally uses.

He used `agent_with_overrides`, the Managed Agents form on Claude Platform that changes an agent's configuration for one session, and listed only the new tool. Overrides never merge with the agent's configuration. A `tools` value replaces the agent's list in full, so it must name every tool the session should have, including the existing ones to keep. In the Python SDK, with `usual_tools` holding the agent's current tool definitions and `status_tool` the new one:

```python
session = client.beta.sessions.create(
    agent={
        "type": "agent_with_overrides",
        "id": agent.id,
        "tools": usual_tools + [status_tool],
    },
    environment_id=environment_id,
)
```

The agent itself keeps its original tool list.